**Turn-scoped system messages in history you write yourself**

A turn-scoped system message (`clear_at: "next_user_message"`, a Claude Messages API beta) never renders when it appears in self-written history with an assistant turn and a user message after it. Few-shot examples and transcripts imported from another system are typical cases. If the model should see the text, leave `clear_at` unset, and the message renders on every request. Otherwise, omit the message. This advice covers self-written history only: a conversation resent with the thinking blocks Claude returned must keep each message exactly as it was, including `clear_at`.